**Isn't auto-approval on by default for sandboxed commands in Claude Desktop Code sessions?**

*I rolled out the sandbox to our Macs and told everyone the prompts would stop. I assumed that anything sandboxed gets approved automatically. Did I break something?*

Nothing is broken, but that assumption is wrong. The Claude Code setting that lets sandboxed shell commands skip approval is `sandbox.autoAllowBashIfSandboxed`, and its default is off. A command running inside the sandbox, which limits its network and file access, therefore doesn't avoid a prompt for that reason alone. In **Manual** and **Accept edits** modes, many sandboxed commands in Claude Desktop Code sessions still pass through Claude Code's regular permission flow and ask the user first.

Setting the key to `true` makes most of them run unprompted. Be careful about doing so in Claude Code managed settings, since those can replace the sandbox that Claude Desktop supplies.